**Short subtitles, an incomplete tally**

Subtitle lines are tiny, so the developer of a film translation tool estimated his token use from the length of the translated text alone. He has since started using adaptive thinking on the Claude API for idioms and wordplay, and his spreadsheet still measures only the few words that end up on screen.

The estimate leaves something out. Claude's reasoning under adaptive thinking takes tokens too, and those tokens can be counted. Instead of inferring usage from subtitle length, he can run a batch of typical lines, count the tokens that the reasoning takes, and add that figure as its own column. Anthropic's cookbook guide "Work with thinking blocks" is the place to learn how. It covers counting the tokens that the reasoning takes, alongside using adaptive thinking and reading and streaming Claude's reasoning.